`<2` and `@0` are the version constraints in the Python and TypeScript install commands for the Anthropic SDK on Amazon Bedrock's `bedrock-runtime` endpoint. Each selects the last major version before API version `2026-10-21`, which Claude models numbered 4.6 or lower don't support on Bedrock.

Python:

```bash
pip install -U "anthropic[bedrock]<2"
```

TypeScript:

```bash
npm install @anthropic-ai/bedrock-sdk@0
```

The latest SDK sends `2026-10-21` by default, and those models can respond to it with a 400 error.